Five minutes and one hour are the two prompt cache lifetimes that a Java developer can request from the Claude API. The choice is made on the cache control object attached to the cached content, such as a system prompt block. In the Claude Java SDK, the one-hour value is `CacheControlEphemeral.Ttl.TTL_1H`, the five-minute value is `CacheControlEphemeral.Ttl.TTL_5M`, and either is handed to the optional `.ttl(...)` call of `CacheControlEphemeral.builder()`.

```java
TextBlockParam.builder()
    .text(longSystemPrompt)
    .cacheControl(CacheControlEphemeral.builder()
        .ttl(CacheControlEphemeral.Ttl.TTL_1H)
        .build())
    .build()
```